**Reading committed files from public GitHub repositories in a Claude Code cloud session**

Committed files in a public GitHub repository remain reachable from an Anthropic-hosted Claude Code cloud session on one condition: the environment's network access has to allow the default allowlist of domains. These files don't travel through the GitHub proxy, the dedicated proxy for GitHub operations. They take the security proxy, the session's HTTP/HTTPS network proxy, because they are served from `raw.githubusercontent.com`, a domain that the default allowlist includes.